**Q: My impression is that AI agents are mostly coding tools, so I assume Claude Cowork is mainly used by developers writing software. True?**

No, Anthropic's figures for Claude Cowork point the other way. The assumption is understandable, since AI agents did make their name writing code. But in its announcement of July 7, 2026, Anthropic reported that it had looked at how people use Cowork, the product where a user hands Claude a task to complete across connected tools, and found that more than 90% of usage was not software development. Most of that usage was everyday knowledge work, with business operations and content creation as the largest categories.